`service_account_id` is the single path parameter of the Claude API's beta List Workspaces For Service Account endpoint. It is a string holding the ID of the service account whose workspace memberships are being listed, and it fills the placeholder in this path:

```
GET /v1/organizations/service_accounts/{service_account_id}/workspaces
```

Besides that parameter, the endpoint accepts two optional headers: `anthropic-version`, which is a string, and `anthropic-beta`, which is an array of `AnthropicBeta` values.